**Q: Before I split anything up on Claude Managed Agents (beta), how can I tell whether my task suits several agents?**

Check whether it's a complex task that spans a variety of surfaces, or one made of multiple well-scoped tasks feeding an overall goal. Multiagent coordination fits those best. Then see which of three patterns matches:

- **Parallelization:** independent subtasks, such as searching multiple sources or analyzing separate files, run simultaneously, and the agent synthesizes the results.
- **Specialization:** work goes to agents with domain-focused system prompts and tools, such as a security agent or a documentation agent, instead of one agent carrying every capability.
- **Escalation:** a more capable agent or model is consulted for a subset of complex subtasks. Consulting a model means giving the session an advisor, which isn't available on Amazon Bedrock.